**My text columns are probably messy, and I have a few yes/no flags too. What will /explore-data tell me about those?**

For string columns, meaning dimensions and free-form text, the /explore-data skill in the data plugin of Anthropic's knowledge-work-plugins repository profiles the minimum, maximum and average length and counts empty strings. It does pattern analysis to see whether values follow a format. It checks case consistency, that is, whether values are all upper, all lower or mixed, and it counts values with leading or trailing whitespace.

Boolean columns, which hold true/false flags, get a shorter treatment: the true count, the false count, the null count and the true rate.